**Q: I'm new to the clinic and my research roadmap has little bracketed labels next to the citations. What do they all mean?**

They record where each citation came from. The research-start skill in the legal-clinic plugin of Anthropic's claude-for-legal repository tells Claude to tag every suggested citation with its origin:

- `[Westlaw]`, `[CourtListener]`, or the MCP tool name: retrieved from a legal research connector.
- `[web search — verify]`: found through a web search.
- `[model knowledge — verify]`: recalled from the model's training data.
- `[user provided]`: supplied by the supervising attorney or the case file.

Whatever the label, the roadmap treats every citation as a lead that you verify before relying on it.